**Does a truncated response get saved in the example async loop?**

*I'm reviewing Anthropic's example Python loop for async tools on the Claude Messages API. Suppose a response runs out of tokens while tests are still going. Will I find that partial response in the history?*

You won't. The loop carries on for responses that call tools, and it has rules for responses that end the turn. A response that stops for any other reason, `max_tokens` being one example, makes the loop end, and that response is left out of `messages`.

Cleanup still happens on the way out. The loop's `finally` block adds unsent final results to `messages`, stops the work of each running call, such as those tests, and ends each one with a `failed` result.